If a hook doesn't fire, a permission rule isn't applied, or an MCP server is absent in Claude Code cloud work even though the files are committed, consider how the session was started. Missing `.mcp.json` servers and missing `.claude/settings.json` hooks and permission rules are expected behavior for a cloud thread in a project. Such threads begin without those pieces and may leave out the repo's skills, agents and commands too, so they pick up less repository configuration than a regular cloud session.